**How to check that a gateway forwards Claude API calls, using `ant`**

A team has placed a gateway in front of the Claude API and wants to try it from the shell with `ant`, the Anthropic CLI. The address `https://gateway.example.com` stands in for the real one.

1. **Recall the command shape.** Commands read `ant <resource>[:<subresource>] <action> [flags]`. If a resource name escapes you, `ant --help` lists them all, and adding `--help` to a subcommand such as `ant messages create` reveals its flags.

2. **Redirect a simple call.** The global flag `--base-url` overrides the API host. Listing models makes a simple first test:

```sh
ant models list --base-url https://gateway.example.com --format json
```

3. **Send a real message.** `ant messages create` sends Claude a message, here addressed to `claude-opus-5-6`:

```sh
ant messages create --model claude-opus-5-6 --max-tokens 1024 \
  --message '{role: user, content: "Hello"}' \
  --base-url https://gateway.example.com
```

4. **Inspect the exchange if something fails.** Repeat the command with `--debug`, which prints the HTTP requests and responses to stderr:

```sh
ant models list --base-url https://gateway.example.com --format json --debug 2> trace.txt
```

5. **Review `trace.txt` before passing it to whoever runs the gateway.** `ant` masks only a fixed set of request headers, among them `Authorization`, `X-Api-Key` and `Cookie`. A token placed in `ANTHROPIC_CUSTOM_HEADERS` is written out as is, like other request headers outside that set. Response headers are left intact too, along with request and response bodies. A trace of step 3 would contain the prompt, and traces of other commands can contain uploaded files or vault secrets.